A record of who uses the plugin, which integrations are available, the practice profile and the installed skills ends up in `~/.claude/plugins/config/claude-for-legal/legal-builder-hub/CLAUDE.md`. The first two items sit under the headings `## Who's using this` and `## Available integrations`. The structure follows a template kept at `${CLAUDE_PLUGIN_ROOT}/CLAUDE.md`, and any parent directories that do not yet exist are created along the way. Writing this file is the job of the `cold-start-interview` skill in legal-builder-hub, a plugin in anthropics/claude-for-legal.